# Design Note: One Token-Counting Script, Several Platforms

**Goal.** A shell script calls the Claude Token Count API, which totals a Message's input tokens and does not create the Message. It already works against `api.anthropic.com` and must also support Google Cloud (Anthropic managed), Google Cloud (Google managed) and Microsoft Foundry, all of which expose this API with their own URL and authentication.

**Decision 1: build the body once.** Anthropic's examples for these platforms share the body fields of the `api.anthropic.com` example:

- `messages`, the conversation turns
- `model`, for instance `claude-opus-5-5`
- `system`, an array of `{"type": "text", "text": ...}` blocks
- `thinking`, given as `{"type": "adaptive"}`
- `tools`, whose entries each hold a `name` and an `input_schema`

The one addition is for Google Cloud (Google managed), whose body also includes `anthropic_version`.

**Decision 2: keep headers per platform.** The sets differ mainly in the credential.

Google Cloud (Anthropic managed):

```bash
-H 'Content-Type: application/json' \
-H 'anthropic-version: 2026-10-21' \
-H "Authorization: Bearer $(gcloud auth application-default print-access-token)"
```

Microsoft Foundry:

```bash
-H 'Content-Type: application/json' \
-H 'anthropic-version: 2026-10-21' \
-H "api-key: $ANTHROPIC_FOUNDRY_API_KEY"
```

Foundry's key travels in `api-key`, so the script must not assume that every platform uses `Authorization: Bearer`. Google Cloud (Google managed) sends `Content-Type` and the gcloud bearer token only.

**Decision 3: store the URL as platform configuration.** Each platform fills its address from different variables. The Anthropic managed Google route reads `ANTHROPIC_GOOGLE_CLOUD_PROJECT` and `ANTHROPIC_GOOGLE_CLOUD_WORKSPACE_ID`, the Google managed route reads `ANTHROPIC_VERTEX_PROJECT_ID`, and Foundry reads `ANTHROPIC_FOUNDRY_RESOURCE`.